Claude Managed Agents has beta status and uses the beta header `managed-agents-2026-04-01`. It accepts migrations from two starting points. The first is a custom loop on the Messages API, where your code calls the model, runs tools and tracks history. The second is an agent built with the Claude Agent SDK. On Amazon Bedrock, parts of the general migration guidance do not apply as written.